**Q: I've got a project ID from Anthropic's Compliance API. How can I see what's attached to the project and who has been granted access to it?**

A: Two sub-paths of the project answer those questions:

```
GET /v1/compliance/apps/projects/{project_id}/attachments
GET /v1/compliance/apps/projects/{project_id}/collaborators
```

The `attachments` endpoint lists the files and documents attached to the project. The `collaborators` endpoint lists the users, groups and organization-wide grants on the project, so its scope is wider than individual people. Both are read operations that take the same `project_id` used by `GET /v1/compliance/apps/projects/{project_id}`, the call that returns detailed information for one project.